Small system disks and tight home-folder quotas are normal on the shared Ubuntu workstations at a design studio. The studio's IT contractor wants to know how much room to clear before putting Claude on machines that can't reach `downloads.claude.ai`.

For the offline Linux package of Claude Desktop on third-party (3P), there are two amounts to plan. The package itself takes about 3 GB of disk space on each device; it carries the Claude CLI binary and the VM workspace bundle along with the app, and offline installers are much larger than standard ones. Separately, every user who runs tasks needs the free space listed in Claude Desktop's system requirements, and that space must be in the user's home folder. On a workstation shared by four people who all run tasks, the contractor checks four home folders as well as the 3 GB for the package.